**Q: The preserved-thinking beta has the same name on every cloud, so I pass it exactly as on the Claude API, right?**

The name carries over, but the mechanism may not. Platforms that offer the preserved-thinking betas, such as `thinking-binding-controls-2026-08-01`, use identical names yet take them differently. Preserved thinking is the check that keeps replayed `thinking` blocks tied to an unchanged conversation history. Establish first where your code runs: the Claude API, Claude Platform on AWS, Amazon Bedrock, Google Cloud Vertex AI or Microsoft Foundry. Then look up whether that platform offers the beta and how it expects to receive it, using the platform's own documentation. Copying the method from another platform is an assumption you have not verified.